Before forecasting anything for a machinery maker, Kwame wants to see how much cash the business has actually produced in past years, and how far back he should look.

The first step of Discounted Cash Flow (DCF) analysis in the valuation reference of the initiating-coverage skill, part of Anthropic's financial-services repository, covers this. It says to collect 3-5 years of historical financials and calculate free cash flow (FCF) for them:

```
FCF = EBIT(1-Tax Rate) + D&A - CapEx - Change in NWC
```

D&A is depreciation and amortization, CapEx is capital expenditures, and NWC is net working capital. Kwame then analyzes historical growth rates and margins and identifies trends and cyclicality. Cyclicality matters later too, since the reference lists ignoring it among common DCF pitfalls and says to normalize earnings for cyclical businesses.